An aquarium's feeding-schedule service is written in Go and has Claude write the keepers' daily briefing. Its developer looked for a single version number to raise so that requests would use Claude API version `2026-10-21`, but in Go a new major version of a module comes with a new import path.

Anthropic's Go SDK 2.0.0 is the first release to use `2026-10-21`, and its module path is `github.com/anthropics/anthropic-sdk-go/v2`. Every import of the SDK and of its packages must start with that path:

```go
// Before
import "github.com/anthropics/anthropic-sdk-go/option"

// After
import "github.com/anthropics/anthropic-sdk-go/v2/option"
```

Once all the imports are changed, fetch the module:

```bash
go get github.com/anthropics/anthropic-sdk-go/v2
```

Calls made through Amazon Bedrock to a model numbered 4.6 or lower are an exception and stay on today's SDK version.